**Worked example: answering an MCP form with an Elicitation hook**

An MCP (Model Context Protocol) server can ask the user for input in the middle of a task, which is called elicitation. Claude Code normally shows an interactive dialog for the request. A hook on the `Elicitation` event can intercept it and respond programmatically, so that no dialog appears.

Suppose a server named `my-mcp-server` always asks for a username, and the answer never changes.

**Target the server.** The matcher for this event is compared with the MCP server name:

```json
{
  "hooks": {
    "Elicitation": [
      {
        "matcher": "my-mcp-server",
        "hooks": [{ "type": "command", "command": "./answer-username.sh" }]
      }
    ]
  }
}
```

**Read the request.** A command hook gets JSON on stdin. Beyond the common input fields such as `session_id`, it contains `mcp_server_name` and `message`. The fields `mode`, `url`, `elicitation_id` and `requested_schema` are optional, so the script should check for them before using them. This request is in form mode, the most common case (common fields omitted):

```json
{
  "hook_event_name": "Elicitation",
  "mcp_server_name": "my-mcp-server",
  "message": "Please provide your username",
  "mode": "form",
  "requested_schema": {
    "type": "object",
    "properties": {
      "username": { "type": "string", "title": "Username" }
    }
  }
}
```

`requested_schema` describes the form's fields, here a single string named `username`.

**Reply.** The script exits 0 and prints an `accept` action. The keys in `content` are the property names from the schema:

```json
{
  "hookSpecificOutput": {
    "hookEventName": "Elicitation",
    "action": "accept",
    "content": { "username": "alice" }
  }
}
```

For any request it doesn't recognize, the script prints nothing and exits 0, which leaves the question to the user in the dialog.